**Someone told me the mcp-builder evaluation report includes the agent's own comments on my server's tools, not only pass or fail. Is that true?**

That is correct. For each task, the report from `scripts/evaluation.py` in the mcp-builder skill (Anthropic's anthropics/skills repository) includes the agent's feedback on the tools, where the agent is the model answering questions through your MCP server. The per-task results also show the prompt and the expected response, the agent's actual response, and whether the answer was correct, marked ✅ or ❌. Duration and tool call details are listed as well, along with the agent's summary of its approach to the question.